**Where a long-running job's output goes when it finally arrives**

A slow job finishes, and your application has its output ready for Claude. Writing it into a plain user `text` block or appending it to the `system` prompt is the wrong delivery; it belongs in a `tool_result` block. Arriving late doesn't earn the output any trust either. With async tools on the Claude API, late results are as untrusted as first results, and whatever other tools return during the wait is untrusted too.